**I've seen both 1.7 and 1.9 as the caching factor for Claude Haiku 5.5 on Claude Managed Agents. Typo?**

Both are correct, and they price the same October 7, 2026 run differently. The factor is the token cost with all input at the input price, divided by the cost with prompt caching.

Anthropic ran each task five times, and the five attempts ran side by side. Those concurrent sessions read each other's cache entries, which lowered the cached cost, so the token counts as recorded give 1.9. Pricing each session by itself removes that sharing and gives 1.7. The lower number reflects a session that reuses only its own earlier prompt, and the higher one includes reuse across parallel sessions on the same task.